# Design note: why MCP SEPs are files under Git

SEP-1850, accepted on 2025-11-28, set the file-based workflow for SEPs, the numbered proposals of the Model Context Protocol (MCP). It listed four problems with the earlier process, which ran on GitHub Issues. This note sets each problem beside the parts of the file-based design that bear on it. SEP-1850 is preserved as a historical record and omits later changes.

**Scattered content.** A proposal's text used to be split among issues, linked documents and pull requests. In the file-based design, each SEP has one home, `seps/{NUMBER}-{slug}.md` in the specification repository, and `seps/` acts as the single source of truth. All discussion surfaces in the pull request thread.

**Hard collaboration.** Long specifications in issue bodies resisted iterative edits and multi-contributor work. Files bring Git's built-in review tooling.

**Weak version control.** Issues lacked the version control capabilities of Git-managed files. Every SEP now sits in version control alongside the specification itself, with history and searchability.

**Unclear status tracking.** Status transitions had no clear mechanism, and different sources of truth could disagree. The workflow uses PR labels together with the file's status for better discoverability, and it gives the job of maintaining them to the sponsor, the Core Maintainer or Maintainer who champions the SEP. The sponsor keeps the `Status` field in the markdown file accurate, applies matching labels and reports each change in a PR comment.

Numbering follows a similar logic. The SEP number is always the number of the pull request that introduces the file, so nobody has to assign numbers by hand.